**I told Claude Opus 5.6 to put the exact SQL in its note before running it. Users see a paraphrase. Better prompt?**

Prompting is the wrong lever here. On Claude Opus 5.6, a note longer than a sentence or two becomes a progress update, the beta Claude API feature that delivers notes between tool calls as `thinking` blocks. The text returned in such a block is a summary of what Claude wrote, so it isn't a place for verbatim content such as a query or other code.

Define a tool that sends the user a message and give it to Claude. When Claude needs to show exact text partway through a turn, it calls that tool, and your application displays the message. Keep progress updates for brief status lines.